**One variable for every local session**

Ravi maintains half a dozen small tools and has typed the same variable into the setup for each project. Whenever he changes the value, he misses one.

Variables in a saved environment reach only the sessions started from it. To cover every local session in the Code tab of Claude Desktop, he adds the variable to the `env` key in `~/.claude/settings.json`:

```json
{
  "env": {
    "NODE_ENV": "development"
  }
}
```

There is a catch in how precedence works. Claude Code ignores the value in this file if that variable is already in the environment Desktop starts the session with. If Ravi's new setting seems to have no effect, that is a possible cause. Dev servers don't get variables added to `~/.claude/settings.json`, so a value meant for his preview server has to be set elsewhere.